Reporting the programs your organizations use is part of preparing for the Enterprise Frontier Safeguards (EFS) beta on Claude Platform on AWS. The reason is that EFS can't be combined with some Anthropic access programs. Send the list to Anthropic support or to your Anthropic account team. One program needs no trade-off, because it can be used together with EFS: the Cyber Verification Program.